**Smoother scrolling, value search and mid-turn checks in Claude Code**

Fullscreen scrolling in the VS Code, Cursor and Windsurf terminals became smoother on April 20, 2026, when Claude Code 2.1.116 had `/terminal-setup` set the editor's scroll sensitivity. A user who remembers a setting's value but not its name was helped too: typing "vim" surfaced Editor mode, because the search in `/config` now matched option values. Waiting for Claude to finish a turn also stopped being necessary before opening `/doctor`.